Sunday dinner is when the Okafor family will vote on its vacation. Chidi has a detailed destination spreadsheet that Claude built, but his parents will not squint at rows of ratings on a laptop. He was planning to copy the numbers into slides himself.

The Claude app can turn the data from a comparison spreadsheet into a PowerPoint presentation for group decision-making. Chidi continues the conversation in which the spreadsheet was created and sends a follow-up prompt: "Create a PowerPoint presentation from this analysis—one slide per destination with key stats, images, and pros/cons. Make it visual and compelling since I'll be presenting to my family to decide together." The request sets the structure, one slide per destination, and tells Claude who the audience is and what they need to decide.